**Q: Someone mentioned "per-message effort" for Claude. Never heard of it. How does it work and when would I use it?**

Per-message effort is a Claude Messages API feature that sets a new effort level by way of a `system` message placed in the `messages` array. Effort controls how many tokens Claude spends on a response. Use this feature when you want to vary that level in the middle of a conversation and still keep the prompt cache.

Only some models support it. Claude Sonnet 5.5 does on supported platforms, with one exception: when `thinking` is `{"type": "between_tools"}`, a per-message `output_config.effort` at a different level returns a 400 error. To vary effort per turn on Claude Sonnet 5.5, use adaptive thinking.